According to its README, the Prior Authorization Review Skill in Anthropic's Claude for Healthcare plugin is aimed at health insurance payer organizations, listed as Medicare Advantage, Commercial, and Medicaid MCOs. The README gives the skill's value proposition in three points: consistent, auditable decision-making; structured documentation for review processes; and freeing clinical reviewers to focus on complex cases. The skill reviews prior authorization requests that providers send to these payers.